The Claude API's web search tool began returning richer SEC filing data on May 18, 2026. The aim of the change was to make it easier to ground financial work in primary sources with citations. Three kinds of workload were named as benefiting: financial research agents, earnings analysis, and due-diligence workflows.